Copy and paste caused this one. The Python code behind a bakery chain's daily-specials writer, running on Azure App Service, defines `AUDIENCE = "api://<APP_ID>"`, and its developer put that same string into the `audience` field of her Anthropic federation rule. The exchange for a Claude API access token was refused.

With Microsoft Entra v2.0 tokens, the app registration that represents the Claude API audience shows up in two forms in Workload Identity Federation:

- When the workload requests its managed identity token, the resource is the identifier URI `api://<APP_ID>`.
- In the federation rule, which matches the token's claims, `audience` is the registration's bare client ID, the `<APP_ID>` GUID with no prefix.

The rule's `audience` must equal the token's `aud` claim exactly. She should decode a sample token, copy its `aud` value into the rule, and leave the `AUDIENCE` constant in her code unchanged.